**How to complete Claude identity verification as an individual**

These steps apply to a person whom Claude prompts to verify their own identity. The check is run with Persona Identities (Persona), the verification partner that Anthropic chose for the strength of its technology, privacy controls, and security safeguards.

1. Get your ID in hand. You need a valid government-issued photo ID, and it has to be the physical document. Original IDs from most countries are acceptable, with a passport, a driver's license, a state or provincial ID card, and a national identity card as common examples.

2. Inspect the document before you begin. It must be clearly legible, undamaged, and unexpired, and it must carry a photo of you.

3. Have a phone with a camera ready. You may be asked to take a live selfie with it.

4. Try again if an attempt is unsuccessful. The verification flow gives you multiple attempts. Most failures are resolved by retaking the photo in better lighting or by switching to a different government-issued photo ID.

Persona collects and holds the ID and selfie that you submit; they are not kept on Anthropic's systems. All data passing through and to Persona is encrypted both in transit and at rest. Anthropic can look at verification records through Persona's platform when it needs to, such as when reviewing an appeal, but it does not copy or store the images itself.